**How are tool search results represented in a request?**

*I expected a tool search result in the beta Messages API to be a plain list of tool name strings. What is the real structure?*

The list holds blocks, not strings. A `tool_search_tool_result` block in the beta Messages API requires `content` and `tool_use_id` and accepts an optional `cache_control`. On success, `content` is a `tool_search_tool_search_result` whose `tool_references` array contains tool reference blocks, each with `type: "tool_reference"` and a `tool_name`.

```json
{
  "type": "tool_search_tool_result",
  "tool_use_id": "srvtoolu_abc123",
  "content": {
    "type": "tool_search_tool_search_result",
    "tool_references": [
      {"type": "tool_reference", "tool_name": "get_weather"}
    ]
  }
}
```

On failure, `content` is a `tool_search_tool_result_error` with an optional `error_message` and an `error_code` of `invalid_tool_input`, `unavailable`, `too_many_requests` or `execution_time_exceeded`.